No particular version scheme is prescribed for Model Context Protocol (MCP) extensions, the optional capabilities that sit beyond the core protocol. Versioning itself is still expected, at the SHOULD level. An author looking for the exact format will not find one in SEP-2133, the extensions proposal from 2025-01-21, which recommends versioning while leaving the method unspecified. That proposal records the design as accepted, and later protocol changes do not appear in it.